Unlike the list command that reads a conversation after the agent has replied, `ant beta:sessions:events stream` follows a Claude Managed Agents session while it is running. This `ant` CLI command takes the session's ID in `--session-id`; combined with `--format jsonl`, it writes every event to stdout (standard output) at the moment it arrives.

```bash
ant beta:sessions:events stream \
  --session-id session_01JZCh78XvmxJjiXVy3oSi7K \
  --format jsonl
```